**Design note: one error label for Claude API failures across several languages**

*Context.* A team calls the Claude API from services written in Java, Go, Ruby and TypeScript, and it wants one dashboard that counts failures by kind.

*Rejected option.* Exception class names make a poor shared label. The same 429 is `RateLimitError` in TypeScript and `RateLimitException` in Java. Go offers no such name at all: its SDK reports every non-2xx response through the one type `*anthropic.Error`, so a label built from the type name would put all Go failures in a single bucket.

*Decision.* Each service reports the API error type string. This is the name the Claude API gives the error, for example `"invalid_request_error"`, `"authentication_error"`, `"rate_limit_error"` or `"overloaded_error"`. All subclasses of `APIStatusError`, the error for a non-2xx HTTP response, expose it, so code can classify a failure by name instead of by status code.

*Implementation.* The way to read the string depends on the language:

| SDK | Accessor |
|---|---|
| Python | `.type` |
| TypeScript | `.type` |
| Ruby | `.type` |
| PHP | `.type` |
| Java | `.errorType()` |
| Go | `.Type()` |

Java and Go call a method, and their method names differ from each other, so a shared snippet cannot be pasted between services unchanged.

*Alerting.* Two labels page a person, because retrying fixes neither. `"billing_error"` is the HTTP 402 response and signals a billing or payment problem. `"permission_error"` is the HTTP 403 response and means the action is not allowed for the credential in use. By contrast, `"overloaded_error"` (HTTP 529) is temporary and retryable, so it goes on a graph without an alert.